Hundreds of financial reports waiting for chart and table analysis call for a different workflow than one interactive question. The work splits into three stages: submit many PDFs to Claude together in one request, check on progress while they are processed asynchronously, and fetch the results after processing ends. On Claude Platform, the tool for this high-volume pattern of PDF handling is the Message Batches API.